**Q: I build on AWS a lot, so I'm curious: what was the thinking behind running Wondr Health's Wonda on Amazon Bedrock?**

The team followed a guiding principle of using proven, dependable tools, picked for production reliability and not for novelty, and running Claude on Amazon Bedrock fit it. Wonda is the AI coaching layer that Wondr Health built with the engineering firm Blank Metal for its weight management program. Jason Dehler, Blank Metal's Healthcare practice lead, tied the choice to the field: "In healthcare, you're not running experiments on users." He went on, "You need a model you can trust to stay in bounds, respond with clinical accuracy, and escalate appropriately if something goes wrong."